**Troubleshooting: startup and sign-in for Claude for Microsoft 365 in Claude for Government**

These checks apply to Claude for Microsoft 365, the Office add-in that opens Claude in a pane in Excel, Word, and PowerPoint. It is in early access in Claude for Government.

*A user is told that Claude for Microsoft 365 is not turned on for their organization.* The **Claude for Microsoft 365** switch under Product availability starts out off, and users who sign in from the add-in get this message while it stays off. The agency's Claude for Government administrators turn it on, either for everyone or for one group.

*Checking the user's account.* The add-in signs people in to their Claude for Government accounts. Ask the same administrators to confirm that a routing rule covers the user and that the user's seat tier has at least one model enabled.

*Checking the sign-in path.* Test the user's default web browser, because sign-in takes place there and not inside the pane. The browser must reach three destinations: the Claude for Government host, the agency's identity provider, and the Claude for Government sign-in service, a separate host that the Anthropic representative provides. Claude Desktop sign-in needs these same hosts.

*Checking the startup library.* When it starts, the pane loads Microsoft's `office.js` library. The device must reach the Microsoft host selected by the `?officecdn=` parameter that was used to download the manifest, the XML file that tells Office where to load the add-in from:

- no parameter: `appsforoffice.microsoft.com`
- `?officecdn=gcc`: `appsforoffice.gcc.cdn.office.net`
- `?officecdn=gcch`: `appsforoffice.gcch.cdn.office.net`
- `?officecdn=dod`: `appsforoffice.dod.cdn.office.net`